# `setting_sources=[]` in the Python Agent SDK

`setting_sources=[]` on `ClaudeAgentOptions` tells the Python Agent SDK not to load user, project or local settings from disk.

```python
from claude_agent_sdk import ClaudeAgentOptions

options = ClaudeAgentOptions(setting_sources=[])
```

The empty list does not switch off everything: managed policy and some other inputs load independently of `setting_sources`. Version matters too. In Python SDK 0.1.59 and earlier, an empty list was handled as if the option had been omitted, so filesystem settings were not disabled, and a newer release is required. The TypeScript SDK is not affected by that problem.